Metal's listing in the Claude marketplace includes four tools for companies and two for deals. The company tools are `list_companies`, `search_companies`, `list_company_tags` and `get_company`. The deal tools are `search_deals` and `get_deal`. Companies and deals are two of the record types that Metal says a user can search across their firm.